An engineer at a manufacturing company is setting up a maintenance-log assistant on Claude in Microsoft Foundry. A prototype on the Claude API had kept inference in the United States with `inference_geo: "us"`, and the engineer wants the Azure-hosted version to behave the same way.

On Foundry, this choice is made through the deployment type. Deployments hosted on Azure can use US Data Zone Standard, which keeps inference within the United States and is equivalent to `inference_geo: "us"` on the Claude API.

The price effect carries over as well. A US Data Zone Standard deployment pays the same 1.1x multiplier, which covers input tokens, output tokens, cache writes and cache reads. Foundry usage is invoiced through the Azure Marketplace in Claude Consumption Units (CCUs) at $0.01 each, converted from the usage rated in USD.